**Glossary: five terms for thinking on the Claude API**

**Adaptive thinking.** The mode in which Claude judges for itself when to reason and how much reasoning a request deserves. Claude 4.6 and later models and Claude Mythos Preview support it, and a request enables it with `thinking: {type: "adaptive"}`. It is intended for agentic work such as multistep tool use, complex coding, and long-horizon agent loops.

**Default thinking state.** What happens when a request has no `thinking` parameter (`Thinking` in the C# and Go SDKs). Claude 5 and later models and Claude Mythos Preview think anyway; every other model does not. On the first group, a response can open with `thinking` blocks, so code should select content blocks by `type`, not by position, and leave room for thinking in `max_tokens`.

**Effort.** The `effort` parameter guides how deeply Claude thinks. With adaptive thinking on, Claude reasons more at higher levels and on more complex queries, and it can answer an easier query directly. How often it does so varies by model: at `high` effort and above, Claude Fable 5.2 and Claude Mythos 5.2 think ahead of almost every reply. Effort promises no particular token count.

**Interleaved thinking.** Reasoning that Claude does between tool calls. A prompt steers it in the same way that it steers thinking before a response. Reflection after tool use is one of the places where thinking helps most, so a prompt can ask Claude to weigh the quality of tool results, plan and iterate on what they reveal, and then take the best next action.

**`max_tokens`.** The hard ceiling on everything a request outputs, thinking and response text together. This parameter, not `effort`, is the one that enforces a limit on thinking costs. The Java and PHP SDKs spell it `maxTokens`; C# and Go spell it `MaxTokens`.